Large and noisy tool outputs are expensive when they enter a model's context window whole, since the irrelevant material consumes tokens along with the useful part. On the Claude API, that material can be stripped out first: Claude writes code that calls the tool in the Code Execution environment and filters the result, for instance by grepping a big file for the key information. Token use can fall dramatically as a result. The capability that makes this pre-filtering possible is Programmatic Tool Calling (PTC).